**Which rules govern creating, changing and promoting an MCP extension**

Someone who wants to create a Model Context Protocol (MCP) extension, iterate on it or promote it could once follow the steps in SEP-2133. Those steps have been superseded, along with the rule that every breaking change needs a new extension identifier. The replacement ties allowed changes and approvals to a maturity stage: Experimental, Beta or Stable. These newer rules come from SEP-3392, the Extension Lifecycle proposal created on 2026-09-25, which leaves the way extensions are negotiated untouched.